**Keeping Agent Sandbox objects readable after GKE drops `v1alpha1`**

An Agent Sandbox object left in `v1alpha1` storage becomes unreadable and undeletable when GKE removes that API version, and it breaks cluster-wide listing of its type. Clusters running Claude Managed Agents sandboxes from the `cma-sandboxes` Helm chart avoid this by storing all sandboxes, sandbox claims, sandbox templates and warm pools as `v1beta1`, in every namespace. Objects belonging to other applications get migrated beforehand. The loop is finished when each line of output ends in `patched (no change)`, and a refused patch means that object needs fixing first. An empty merge patch does the storing, in step 2 of the migration:

```sh
for type in sandboxes.agents.x-k8s.io sandboxclaims.extensions.agents.x-k8s.io sandboxtemplates.extensions.agents.x-k8s.io sandboxwarmpools.extensions.agents.x-k8s.io; do
  kubectl get "$type" -A -o jsonpath='{range .items[*]}{.metadata.namespace} {.metadata.name}{"\n"}{end}' |
    while read -r namespace name; do kubectl -n "$namespace" patch "$type" "$name" --type=merge -p '{}'; done
done
```